**Questions and answers: studying the publishing landscape with Claude's bioRxiv connector**

*Is the connector only for bench scientists?*
No. Claude's bioRxiv connector, which reaches the bioRxiv and medRxiv preprint servers, serves academic researchers, PhD students and postdocs, and pharmaceutical and biotech scientists. It is also meant for journal editors and publishers, grant reviewers and funding officers, science journalists, and meta-researchers and bibliometricians, who study research dissemination itself.

*How far ahead of journals are preprints?*
In fast-moving areas, they give researchers a 3-12 month lead over formal publication.

*Can an editor see which journals publish from the preprint pool?*
Yes. The search_publisher_articles tool filters published preprints by journal or publisher using a DOI prefix, the leading part of the identifier. A suitable prompt is "Track preprints that were published in high-impact journals with DOI prefix 10.1126 (Science)".

*How is a funder's output found?*
The search_by_funder tool looks up research funded by a specific organization, for example NSF, NIH or the European Commission, using that organization's ROR ID. Funding officers and grant reviewers use it to track what grants have produced, and meta-researchers can investigate funder impacts on research dissemination.

*What growth and readership data is available?*
Two tools, get_content_statistics and get_usage_statistics, report metrics over time on submission volumes, cumulative growth, abstract views, full-text views and PDF downloads. These figures are platform-wide. They fit a request such as "Analyze preprint submission trends and usage statistics for platform growth over time".